`ZOOM_SDK_KEY` and `ZOOM_SDK_SECRET` are two required variables in the Unreal Meeting SDK environment variables reference of the partner-built Zoom plugin (GitHub repository anthropics/knowledge-work-plugins). The first is the SDK signing identity, and the second is the server-side signing secret. Both values are found in the same place: Zoom Marketplace -> Meeting SDK app -> App Credentials.